Among the tools of the Remesh connector for Claude are several for analyzing study results from the Remesh research platform. These include `get_analysis_result`, `get_correlation_matrix`, `get_crosstab_participant_stats` and `get_quantitative_stats`. Two others share the word relevant in their names: `get_relevant_insights` and `get_relevant_responses_and_poll_results`. The connector's listing says that users can explore results across topics, sentiment, poll statistics and audience segments.